A ticket-resale marketplace prototyped its lead agent in Python. The production services run on Go and Java, and the developer porting the list of helper agents can't find `predefined_agents` under that spelling in either SDK.

The fields of the `multiagent` block in Claude Managed Agents (beta), which sets the agents that a lead agent can call, are spelled differently across SDKs:

* **Python and JSON:** `multiagent`, `subagents`, `workflows` and `predefined_agents`.
* **Java and PHP:** the list is `predefinedAgents`.
* **C# and Go:** the list is `PredefinedAgents`, and the blocks around it are `Multiagent`, `Subagents` and `Workflows`.

The Go service therefore sets `PredefinedAgents` of `Subagents` in `Multiagent`, while the Java service uses `predefinedAgents` under `subagents`. The list under `workflows`, which names the agents that a background workflow can use, follows the same spellings. Both lists belong to the `multiagent_20261001` type, which is unavailable on Amazon Bedrock.